Players on a chess-coaching app usually reply within seconds, yet a few positions keep them thinking past five minutes. The developer needs a threshold for switching the prompt cache from its 5-minute duration to the 1-hour one, which has a higher write price.

Count the share of turns that follow a long pause. In Anthropic's 20-issue triage job, the two durations broke even at about 3% of turns paused: about 3.3% on Claude Sonnet 5, 3.1% to 3.2% on Claude Opus 5.5, and about 3.1% on Claude Sonnet 5.5. Below that share the 5-minute cache tends to cost less, and above it the 1-hour cache does.

Treat the figure as a guide. It is a median across sessions and depends on context size at each turn. At 5% paused, the settings still tied on Claude Sonnet 5, because those pauses fell on small prefixes.